When Claude runs `git config user.name "Your Name"` in Claude Code and the write fails, the cause can be Bash sandboxing. That command modifies `.git/config`, one of the configuration files on which sandboxed writes can fail despite sitting in a working directory. Others in the same group are `.git/hooks`, `.mcp.json`, `.zshrc`, `.vscode`, `.idea`, `.claude` settings files, and most of `~/.claude`. The fix is to make the change by hand, outside Claude Code, instead of through a sandboxed command.